**Asking an agent to summarize Git history and reading its answer**

Getting a summary of recent repository activity from a Python agent takes four steps: open a client configured with the Git MCP (Model Context Protocol) server, send the question, iterate over the response messages, and read `.result` on the last one. The Claude Cookbook does this with two Claude Agent SDK classes from `claude_agent_sdk`, `ClaudeAgentOptions` for configuration and `ClaudeSDKClient` for the agent loop. The variable `git_repo_root` holds the repository's root path.

```python
from claude_agent_sdk import ClaudeAgentOptions, ClaudeSDKClient

git_mcp = {"git": {"command": "uv", "args": ["run", "python", "-m", "mcp_server_git", "--repository", git_repo_root]}}

messages = []
async with ClaudeSDKClient(options=ClaudeAgentOptions(
    model="claude-opus-5-5",
    mcp_servers=git_mcp,
    allowed_tools=["mcp__git"],
    disallowed_tools=["Bash", "Agent", "WebSearch", "WebFetch"],
    permission_mode="acceptEdits",
    setting_sources=[],
)) as agent:
    await agent.query("Summarize recent activity in this repo's git history.")
    async for msg in agent.receive_response():
        messages.append(msg)

answer = messages[-1].result
```